A Claude Tag Bundle's credentials, which let Claude call outside services from Slack, are usable by more people than the one who added them. Anyone able to work with Claude where the Bundle is attached can have Claude use them. For that reason, each secret you add through the Claude Tag API (beta, Claude Enterprise organizations only) should carry only the access that Claude needs.